`bash`, `text_editor` and `memory` are the tool names for three client-side tools used with the Claude Messages API at `/v1/messages`. The bash tool and the text editor tool run in your environment. The memory tool relies on client-side storage, so you control how long its data is retained. Each one is HIPAA eligible and eligible for zero data retention (ZDR), under Legacy ZDR as well as Enterprise Frontier Safeguards (EFS ZDR), which is in beta.